**If my MCP server passes tools in a sampling request, the client runs them and hands me the final answer, right?**

No, execution is your server's job. The Model Context Protocol proposal SEP-1577 (created 2025-09-30) requires a server-side tool loop for tool calling in sampling:

1. The server sends `sampling/createMessage` with `tools`.
2. The response may contain tool calls.
3. The server calls those tools by itself.
4. The server sends `sampling/createMessage` again, this time injecting the tool results.

The client supplies the model access and tokens, under the user's supervision, and it must have the `sampling.tools` capability. SEP-1577 is a historical record of the accepted design, so confirm the details against the current MCP specification.